**Q: I've got about two pages of notes on how the agent should treat its memory for this particular run. Is there somewhere to put them, and will they fit?**

Put them in the optional `instructions` field of the `memory_store` resource when you create the Claude Managed Agents (beta) session. They fit only if they come to 4,096 characters or fewer, because that is the field's cap. The text is session-specific guidance on using that one store, and the agent sees it next to the store's own `name` and `description`. A short entry in Python looks like this:

```python
{
    "type": "memory_store",
    "memory_store_id": store.id,
    "instructions": "Past release checklists. Read before drafting notes.",
}
```

The `description` says what the store contains, so `instructions` can stick to how this session should use it.